Sales reps at a solar-panel installer want a button that produces a pitch deck for a homeowners' meeting. The developer expects to need several rounds of drafting and repair, and is unsure how much to say about appearance.

Claude's latest models, such as Claude Opus 5.6, create presentations, animations and visual documents with strong instruction following, and they usually produce usable output on the first try. For the best results, the Claude API prompt names the topic and asks for design quality explicitly:

```text
Create a professional presentation on rooftop solar for homeowners. Include thoughtful design elements,
visual hierarchy, and engaging animations where appropriate.
```

The button's code swaps in whichever topic the rep chooses and keeps the second sentence fixed. "Usually" is not a guarantee, so the rep still looks through the deck before presenting it.